A potter supplied a web link to a photo of her glazed mugs for a post. The design came back looking complete, but the main image is a generic scene of clouds and hills. She can't see why, since nothing reported a failure.

According to the gotchas file of the canva-creator skill in Anthropic's small-business plugin, Canva does not return an error when an autofill image field, a template's image slot filled through the API, gets an invalid value. That covers an empty string, a file path, a URL, and a stale or invalid `asset_id`. Canva silently renders the template's default placeholder graphic instead, such as that landscape. The design looks "finished", but the hero image is stock art rather than the owner's product photo.

The skill therefore has Claude upload the photo first and pass only a confirmed `asset.id` into each image field.